Writing a zero score for a crashed grader does two kinds of damage to an eval of a Claude app. The harness fault counts against the model, and the row takes the `(case, rep)` slot in `results.jsonl`, which makes resume pass over that case permanently. The same applies to tool exceptions, wall-clock timeouts, served-model mismatches and API errors that outlast retries. The `/claude-api build-eval` workflow logs all of them to `errors.jsonl` with failure class, retry count and, for completed calls, `model`/`usage`.